**A customer says our Claude-powered summarizer was slow yesterday. How do I find that request?**

*Right now I grep logs and guess. I also can't tell which feature is eating our tokens.*

OpenTelemetry tracing from the Claude API and the Anthropic SDK addresses both problems. Each Claude request can appear inside your application's own traces, linked to the user or the feature that sent it, so you can go from the customer's summarizer activity to the model call behind it. From there, the traces help you debug requests that failed or ran slowly. They also let you track latency and token spend. One more use is evaluation: you can build evals from real traffic recorded in those traces.